**`expires_in_seconds` on Claude API file uploads**

`expires_in_seconds` is an optional numeric form-data parameter of Upload File (`POST /v1/files`), a beta Files method of the Claude API. It counts the seconds from the moment of upload until the file expires. Once the file expires, its bytes are permanently unavailable. The minimum allowed value is 3600, which is one hour, and the maximum is 7776000, which is ninety days.